**Can the pricier Claude model really be the cheaper choice?**

*A colleague says moving our agent to a more expensive Claude model could lower our spend. That sounds backwards to me.*

Your colleague may be right. A Claude model with a higher sticker price can cost less overall when it finishes the job in fewer turns. Each turn bills tokens, so a model that needs fewer of them can make up for its higher rate. The condition matters, though: the saving exists only if the turn count actually drops on your work. Compare the candidates on the Claude API by cost per completed task, the total paid to finish one job, and the sticker price stops being the deciding figure.